Three forms of scope appear for every Zoom endpoint that deals with account roles: a plain scope name, the same name with `:admin` appended, and the same name with `:master` appended. For listing roles, that yields `role:read:list_roles`, `role:read:list_roles:admin` and `role:read:list_roles:master`. No endpoint in the group is missing a variant. This is how the Zoom Account Roles endpoints are documented in `granular-scopes.md`, the OAuth reference bundled with the Zoom plugin in Anthropic's knowledge-work-plugins repository.